The `nda-review` skill (commercial-legal plugin, Anthropic's claude-for-legal repository) covers gaps in a team's playbook by asking. If the config has no `NDA triage positions` yet, or is silent on a term in the NDA under review, such as residuals clauses, survival period, or one-way NDAs where the company is the receiver, Claude is told to ask the user when that term should be GREEN, YELLOW or RED. It then records the answer in `~/.claude/plugins/config/claude-for-legal/commercial-legal/CLAUDE.md` so the next review is consistent, and continues the triage with the new position.